A new operations hire at a web agency, Tunde, has been asked to look over the tools the team might plug into Claude. One entry in the Claude marketplace is unfamiliar to him, and he wants to know what kind of software it is before he recommends it. The entry is Productive, and its marketplace listing calls it "the agency management platform that connects sales, projects, resourcing, time tracking, budgeting, and invoicing in one place." That is the vendor's own description. For Tunde it means the product is aimed at agencies and spans the work from winning a deal through staffing it, recording hours and billing the client. The listing is for a connector that brings a Productive workspace into Claude.